Grant applications at a conservation nonprofit are drafted by one Claude model that consults another for strategy. This is the advisor tool (beta): the executor does the work and the advisor gives guidance. The developer moves the executor to Claude Fable 5.2, leaves Claude Fable 5.1 as advisor, and receives a 400 `invalid_request_error`.

An advisor must be at least as capable as its executor. A Claude Fable 5.2 or Claude Mythos 5.2 executor therefore accepts only those two models as advisor, and Claude Fable 5.1, Claude Mythos 5.1, and every other model are refused.

The fix ships in the same change as the executor upgrade. In the advisor tool definition, set:

```json
"model": "claude-fable-5-2"
```

`claude-mythos-5-2` is also valid. Because this edits `tools`, apply it in new conversations.